Devraj manages the website of a regional travel publisher that is moving its articles to new addresses. He also suspects that two of his pages compete for the same searches, and he wants to know whether one add-on for an AI agent addresses both jobs.

The SEO Skills plugin, made by Surendran B, names both topics in its listing in the Claude plugin marketplace. According to that listing, it covers "settled-window comparisons, striking-distance wins, CTR bleed audits, branded splits, cannibalization, 301 migrations, and H1 alignment." For Devraj, 301 migrations is the item about redirecting old addresses to new ones, and cannibalization is the term for pages competing with each other. CTR means click-through rate, and H1 is a page's main heading. He can compare his task list with these seven topics at https://claude.com/marketplace/plugins/seo-skills.